A game developer asks Claude Code to "recommend automations for this project" and then reads through the list of add-ons that the recommender draws on. Nothing in it is specific to his game engine, and he wonders whether the list covers everything that exists.

It does not. The list is the plugins reference of the claude-automation-recommender skill, part of the claude-code-setup plugin in anthropics/claude-plugins-official. Plugins are installable collections of skills, commands, agents and hooks, and this reference names only those from the official repository, such as plugin-dev, code-review, hookify and the language server plugins. Its note reads: "These are plugins from the official repository. Use web search to discover additional community plugins." The skill therefore directs Claude to web search for community plugins beyond the official tables. A plugin's absence from the reference tells him only that the official list does not include it.